To save money, an agent developer may want a cheaper Claude model to handle simple steps. Swapping the model in the main loop forces a full prompt cache rebuild on the Claude API, since each cache belongs to one model and nothing placed in `messages[]` can carry it across. Hand the cheap work to a subagent instead. The main conversation never changes model, so its cached prefix continues to be read.